**Q: How do I start a spoken chat with Claude on my laptop, and how do I get out of it?**

In Claude Desktop or Claude on the web, log in, open a new chat, and click the sound wave symbol at the lower right corner of the chat window. That turns on voice mode, Claude's spoken-conversation feature. As you talk, your words fill the chat input on their own, and Claude replies once you have finished your prompt.

Voice mode doesn't switch itself off after one exchange. Claude stays in it until you click the "Stop" button, which also sits in the lower right corner of the chat window.